**Q: Uploading files from Ruby: do I have to open an IO handle myself? And can I say what content type the file is?**

A raw IO handle is not the only choice. Version 0.1.0-beta.2 of the Anthropic Ruby SDK, released on 2025-04-09, began accepting `Pathname` alongside raw IO handles for file uploads. For the content type, version 0.1.0-beta.7, released on 2025-05-15, added support for specifying it with the `FilePart` class. The two additions answer separate needs: `Pathname` is an alternative way to supply the file, and `FilePart` is the class to use when you want to state the content type. Both changes came in 0.1.0 beta releases, before version 1.1.0.